**Giving a new Managed Agents session persistent memory in Python**

To let a Claude Managed Agents agent pick up user preferences saved in earlier sessions, start its session with a memory store (beta) attached. You need the store's ID, which begins with `memstore_`, plus an existing agent and environment. Describe the attachment as a dictionary, then hand it to the Python SDK's `client.beta.sessions.create` method through `resources`.

```python
memory = {
    "type": "memory_store",
    "memory_store_id": store.id,
    "access": "read_write",
    "instructions": "User preferences and project context. Check before starting any task.",
}

session = client.beta.sessions.create(
    agent=agent.id,
    environment_id=environment.id,
    resources=[memory],
)
```

Session endpoints, including this attachment, use the `managed-agents-2026-04-01` beta header.